Accepted credentials on a self-hosted Claude Managed Agents server have a closed list of origins. A credential is valid there only if you set or created it, your identity provider issued it, or the server generated it. An example of the last origin is the token that the server hands a worker with each piece of work, a worker being a program that runs the agent's tools in sandboxes. Anthropic isn't on the list.